**The approval card in the Claude Code VS Code extension**

The approval card in the Claude Code VS Code extension lets you choose which settings file receives a permission rule that you save. Among the destinations is the project's shared file, `.claude/settings.json`. Take care with that choice, because a rule saved there changes the behavior for everyone on the project. The CLI offers no such selection: Claude Code in the terminal writes the saved rule only to your local file, `.claude/settings.local.json`.